**I'm new to this. When Claude answers using web search, how do I find out which bit of text backs up a particular claim? A list of links isn't really enough for me.**

Look for `CitationsWebSearchResultLocation` in the response. When Claude uses its built-in web search tool, this type gives the specific text citations that support Claude's statements. It differs from `WebSearchResultBlock`, which is an individual search result with a title and URL. The result block tells you what Claude found, and the citation tells you which text stands behind what Claude said. Apps typically render these citations inline, with links back to the cited material. The Claude Academy course "Claude with Google Cloud's Vertex AI" covers both types.